**Q: I archived a Managed Agents session by mistake. Which SDK call unarchives it so I can send more messages?**

A: None exists. In Claude Managed Agents, archiving makes a session read-only, and there is no unarchive. Deletion is final as well. These are the two calls, both under the SDK's `beta` namespace:

```
client.beta.sessions.archive(sessionId)
client.beta.sessions.delete(sessionId)
```

The first leaves you with a read-only session, and the second removes the session permanently. Since neither can be reversed, treat both as deliberate actions taken on explicit request. After an ordinary run, leave the session alone, because it serves as the debugging record in the Console session viewer.